The directors at Helen's nonprofit are used to a certain slide order and a certain set of metrics. Whenever a new layout appears, the first minutes of the meeting go to questions about why this quarter can't be compared with the last. Helen had planned to describe the old format slide by slide in her prompt.

There is a shorter route when building the deck with Claude Cowork: drop the previous quarter's board deck in with the local files that Claude can access through Claude Desktop. Claude picks up the structure the board has already seen and keeps the metrics comparable quarter over quarter. The earlier deck is optional context rather than a requirement, and it is there for continuity and comparison, which is what Helen's directors keep asking for.